**Q: Setting up permissions for a Zoom AI Companion integration. My understanding is that they're all admin read scopes. True?**

A: True for the list in the AI Companion Integration guide of the partner-built Zoom plugin for Claude (anthropics/knowledge-work-plugins). It gives three required scopes, and each follows the `:read:admin` form:

| Scope | Description |
|---|---|
| `meeting:read:admin` | Read meeting data including summaries |
| `recording:read:admin` | Access recordings and transcripts |
| `user:read:admin` | Read user data for archives |

Summaries fall under the meeting scope, and transcripts fall under the recording scope. The user scope supports the archives of AI Companion conversations. The guide also warns that some endpoints require an admin role.